**Missing conversations after a Claude Desktop fleet returns to MDM**

Users may report that conversations have vanished after their device was taken off the Enterprise Admin Console and put on a managed profile (a macOS configuration profile, Windows registry policy, or Linux managed settings file). The conversations made under the console's configuration are still stored on the device. What leaves them out is the app's history under the profile. An administrator can open a way to import them through the profile key `claudeAiImport`, with `enabled` as `true`.